**Sending notifications, window titles and bells from a Claude Code hook**

A hook that has no controlling terminal may still need to ring a bell, set a window title or raise a desktop notification. Claude Code made this possible on May 13, 2026, in version 2.1.141, by extending the JSON that hooks output. The new field for these effects was named `terminalSequence`.